For a team looking to cut the cost of a commerce agent, the biggest candidate is reusing the parts of a request that repeat. Writing a prefix to cache costs a premium of roughly 1.25x, but the prefix has paid for itself by the second time it is used. Where traffic is customer-facing and high in volume, the cheapest setting, the default expiration of 5 minutes, can be enough to achieve very high cache levels. These points come from the discussion of prompt caching in Anthropic's September 2, 2026 commerce agents guide.